A workspace in Claude Models on Google Cloud (Anthropic managed) owns resources but doesn't restrict who can reach them. Each workspace has its own ID, and files, skills, batches, Claude Managed Agents sessions and other workspace resources belong to the workspace whose ID was set for the request. Access comes from IAM roles. Since those are granted on the Google Cloud project, a role covers every workspace in that project.